If a dollar amount in Anthropic's Claude Platform benchmark charts does not look like a billed total, check how it was derived. Some charts take the token counts of every request and price them at set rates instead of reporting invoices. Unless noted, the rates in the cost-optimization guide are the list prices, in US dollars, in effect at the time each benchmark ran. Charts built from token counts this way are labeled "notional USD."